**I'm on Amazon Bedrock, and `claude --resume` didn't bring back the model the session was on. Bug?**

That is expected. Claude Code usually resumes a session on its saved model, but it follows the model priority order instead (`/model`, `--model`, `ANTHROPIC_MODEL`, the `model` setting, then `ANTHROPIC_DEFAULT_MODEL`) in cases such as these:

- Your provider uses provider-specific deployment IDs rather than Anthropic model IDs, as Amazon Bedrock, Google Cloud's Agent Platform, and Microsoft Foundry do.
- You set an alias variable such as `ANTHROPIC_DEFAULT_OPUS_MODEL`, or you set `ANTHROPIC_DEFAULT_MODEL` under the conditions where it takes effect.
- The saved model has been retired, or the `availableModels` allowlist excludes it.

The first case covers you. Pass `--model` or set `ANTHROPIC_MODEL` when you resume to choose the model yourself.